A bottom-up build order for a new Celigo integration can be drawn up before anything exists on the platform, starting from requirements about systems, data, schedule and error handling. The Celigo plugin in the Claude marketplace has a command for this planning step, and it stays at the design stage without creating any resources. The command is:

```
/celigo-plan-integration
```